An OAuth sign-in to an MCP (Model Context Protocol) server stops with a failure in Claude Code when the issuer named in the authorization response isn't the expected one. Setting `MCP_SDK_GENERATION=v1` turns on compatibility mode, which lets such a sign-in proceed and leaves you exposed to an authorization server mix-up attack, so remove that variable once your servers work without it. The rejection is standard behavior of the v2 client runtime, the sole runtime from Claude Code v2.1.323 onward.